**Setting effort once versus per skill in Claude Code**

*How do I change how much effort the model uses in Claude Code? And can one skill use a different level from the rest of my session?*

Both are possible. Claude Code 2.1.76 (March 14, 2026) introduced the `/effort` slash command, which sets the model effort level. For the per-skill case, version 2.1.80 (March 19, 2026) added support for an `effort` key in the frontmatter of skills and slash commands. When such a skill or command is invoked, its `effort` value overrides the model effort level.

That 2.1.80 release also improved `/effort` itself: if you are on auto, the command shows what auto currently resolves to, matching the indicator in the status bar.